Collecting enforced settings across a whole organization tree takes one request per linked organization, and the parent organization stays out of the loop because it cannot be targeted. In the cURL command below, `$ORG_UUID` holds the UUID of an organization linked under the parent:

```bash
curl --fail-with-body -sS \
  "https://api.anthropic.com/v1/compliance/organizations/$ORG_UUID/settings" \
  -H "x-api-key: $ANTHROPIC_COMPLIANCE_ACCESS_KEY" \
  -H "anthropic-version: 2026-10-21"
```

The `x-api-key` header carries the Compliance Access Key. This request is the Get effective organization settings call of Anthropic's Compliance API.